**`$env:` assignment for Claude Code in Windows PowerShell**

In Windows PowerShell, the `$env:` syntax sets an environment variable for Claude Code. Assign the value and then start `claude`:

```powershell
$env:API_TIMEOUT_MS = "1200000"
claude
```

That assignment covers the current terminal session. For a value that holds in every session, run the following command and then open a new terminal:

```powershell
[Environment]::SetEnvironmentVariable("API_TIMEOUT_MS", "1200000", "User")
```